At a small software company, a product manager evaluates tools partly by asking whether their makers rely on them for real work. She also wants to know if an agent app could help with her own mix of customer conversations, early mockups, and releases.

Anthropic says that the team behind Claude Duet, its app in which Claude works as a proactive agent, uses the app to build the product itself. Its example is Karan Ahuja, who leads the Claude Duet team. He works with Claude Duet to schedule user interviews, to partner with him on prototypes, and even to ship code. Those three uses line up with the range Anthropic lists for the app, from administrative tasks such as scheduling meetings to more complex work such as prototyping and building web apps.